To find the documents that matter most for a case theory, called hot docs, a witness's record is first collected and ordered by date. The collection covers what the witness wrote, sent or received, anything mentioning the witness by name, and calendar entries and meeting notes with the witness present. It comes from Everlaw, Relativity or DISCO when such an eDiscovery platform is connected. This is "Pull their documents," Step 2 of the `deposition-prep` skill in the litigation-legal plugin of Anthropic's claude-for-legal repository.